**Honestly I'd love to hand this thinking migration to Claude. What do I type, and is there a look-but-don't-touch version?**

The `/claude-api` command covers both. To see what would break when a project leaves extended thinking (the `budget_tokens` mode), with no edits made:

```text
/claude-api check what moving off extended thinking changes in this project, as https://platform.claude.com/docs/en/build-with-claude/extended-thinking/migration describes. Don't edit code.
```

To migrate the existing project to adaptive thinking, where `output_config.effort` sets the depth:

```text
/claude-api migrate from extended thinking to adaptive thinking in this project, as https://platform.claude.com/docs/en/build-with-claude/extended-thinking/migration describes
```

Each prompt points Claude to the migration page by URL. Requests to Claude Haiku 4.5 and Claude Opus 4.5 should keep `budget_tokens`, because those models have only extended thinking. After migrating, test a sample of real Claude API requests before you move traffic.